A plugin author may have a plugin installed from a marketplace and a work-in-progress copy with the identical name on disk. Starting with Claude Code 2.1.74 (March 12, 2026), the local development copy won that name conflict, unless the plugin was force-enabled by managed settings. The override applied to copies supplied through the `--plugin-dir` flag.